**Q: I assumed every official Claude client could retry refusals on a backup model. Which ones leave me on my own?**

**A:** There are two kinds of gap. The Rust SDK and the `ant` CLI don't include the client-side refusal fallback middleware at all. That middleware is the beta feature that resends a request on a fallback model after `stop_reason: "refusal"`.

The second gap is narrower. PHP does have the middleware, `RefusalFallbackMiddleware`, but it only handles Create a Message calls made through the beta namespace. The PHP clients for Amazon Bedrock (`bedrock-mantle`) and for Microsoft Foundry have no beta namespace. On those two clients, you write the refusal retry yourself.